**How do I save a Claude Files API file onto my machine's disk? Node.js, TypeScript SDK, and I have the file ID.**

It takes three awaited steps. First, `client.files.download(fileId)` fetches a response. Next, `Buffer.from(await response.arrayBuffer())` converts the response body into a Node.js `Buffer`. Finally, `fs.promises.writeFile` puts that buffer on disk.

```typescript
import Anthropic from "@anthropic-ai/sdk";
import fs from "fs";

const client = new Anthropic();

const response = await client.files.download("file_011CNha8iCJcU1wXNR6q4V8w");
const content = Buffer.from(await response.arrayBuffer());
await fs.promises.writeFile("output.txt", content);
```

Swap in your own file ID and target path. The call needs no beta header, but it does need `@anthropic-ai/sdk` 0.119.0 or later. The Files API isn't available on Amazon Bedrock or Google Vertex AI.